**Glossary: identifiers, fields and screens for managing linked customers**

The terms below belong to linked billing in Claude Platform OAuth, a Beta Service. Response fields are those of `GET /v1/user_profiles/{id}` when it is called with the app's client ID in `oauth_app_id`.

**User profile (`uprof_…`).** The app owner creates one in its own organization in order to link a customer, and stores the ID.

**Connection (`connection_id`, `ocon_…`).** Linking produces this record, which ties the customer's Claude organization to the user profile. Its ID is stored at link time as well.

**`oauth_connections.data`.** This field lists the profile's connections to the app, whatever the profile's status. It holds up to 100 entries, and `truncated` is set if some might be missing.

**`last_revoked_at`.** On a `disconnected` profile, one that was linked and whose connections have ended, this gives the time the last connection ended.

**`last_revoked_reason.type`.** This states why it ended. Two example values are `revoked_by_app_owner`, where the app owner's organization or back end unlinked the customer, and `revoked_by_admin`, where a member of the customer's organization with the Admin or Billing role unlinked the app.

**User profiles page.** This Claude Console page, at platform.claude.com/customers/user-profiles, shows **Requests**, **Tokens** and **Your spend** per profile for the last 28 days. A clicked profile offers 7, 28 or 90 days.

**Overview tab.** An app's **Overview** tab also lists its linked customers.

**Client assertion.** This JWT for the app's **Expected audience** serves as client authentication when unlinking through `auth.claude.com`. Anthropic's samples load it from the file that `CLIENT_ASSERTION_FILE` names, or take it pasted over `YOUR_CLIENT_ASSERTION_JWT`.